US-only inference, which keeps a usage-based Claude Enterprise organization's model processing in the United States, raises the usage rate for newer models. While it is on, usage of Claude Opus 4.6, Claude Sonnet 4.6, and later models is billed at 1.1x standard API rates. Requests on Claude Opus 4.5, Claude Sonnet 4.5, Claude Haiku 4.5, or earlier models are billed at the standard rate. Organizations whose setting is locked on, through a prior opt-out from global routing or a contract requirement, keep their existing pricing terms.